**Minimal federation setup for the Claude API in Terraform: which optional fields can I skip?**

Two are usually best left out. The first is `audience` on the federation rule, which you set only when your workloads mint tokens with a custom audience. The second is inline keys in the federation issuer's `jwks` attribute. Keys written there rotate only when you edit the configuration, so let the issuer find its signing keys through OIDC discovery instead. With Anthropic's Terraform provider, an issuer for GitHub Actions needs no keys at all:

```hcl
resource "anthropic_federation_issuer" "github" {
  name       = "github-actions"
  issuer_url = "https://token.actions.githubusercontent.com"
}
```

If your organization already has a GitHub Actions issuer, import it rather than creating another, and set `name` to its existing name.